**Do I need a switch over block types to resend an assistant turn?**

*For multi-turn chats with Claude in C#, I was about to write a big `switch` that rebuilds each response block as its request equivalent. Is there something shorter?*

One LINQ expression does it. Each block in a response's `Content` has a `Json` property, and `ContentBlockParam` can be constructed from it. Map the blocks with `Select`, call `ToList()`, and assign the result to an `AssistantMessageParam`. Add `using System.Linq;` at the top of the file.

```csharp
messages.Add(new AssistantMessageParam
{
    Content = first.Content.Select(b => new ContentBlockParam(b.Json)).ToList(),
});
```

In this Anthropic C# SDK snippet, `first` is the result of an earlier `client.Messages.Create` call and `messages` is the `List<MessageParam>` that you send with the next request.